AI Fluency for Scientists (beta) is a course on Claude Academy. It is a structured program that shows scientists how to approach their work in an AI-fluent way. The course contains 40 lessons and runs about 3 hours in total. It carries a beta label, and finishing it does not earn a completion badge.